**Why Claude Code keeps asking before entering a worktree elsewhere**

You may have picked "don't ask again", or added a permission rule for the tool, and still see Claude Code request approval when Claude moves to a worktree. That happens when the target lies outside the repository's `.claude/worktrees/` directory. Entering such a path relocates the session's working directory, write access, and project configuration, including `CLAUDE.md` and settings. Only `bypassPermissions` mode skips the question. The tool call being approved is `EnterWorktree`, which Claude uses to enter git worktrees.